# Porting note: removing a Managed Agents session budget in each SDK

Claude Managed Agents is in beta (header `managed-agents-2026-04-01`) on the Claude API, Claude Platform on AWS and Claude Models on Google Cloud (Anthropic managed). A session's `budget` is an optional hard cap on spend priced at public list rates. Removing it means updating the session with `"budget": null`, and each language expresses that null in its own manner.

Python is the reference version:

```python
unbudgeted_session = client.beta.sessions.update(session.id, budget=None)
print(unbudgeted_session.budget)  # None
```

Three languages use their plain null value. TypeScript writes `budget: null`, Ruby writes `budget: nil`, and C# writes `Budget = null`.

Three more use a wrapper or helper:

- Go: `Budget: param.NullStruct[anthropic.BetaManagedAgentsBudgetLimitParam]()`
- Java: `.budget(Optional.empty())`
- Rust: `.budget(Nullable::Null)`

PHP sends the null through request options: `requestOptions: ['extraBodyParams' => ['budget' => null]]`. On the command line, the CLI flag is `--budget null`.

**Verifying a port.** Whatever the language, a successful removal has two visible results. The `session.updated` event arrives with `budget` equal to `null`, and any work that the budget had paused starts again.

**Testing caution.** Use a fresh budgeted session for each test, because removal cannot be undone: after it, the session can never be given another budget. Code whose goal is more headroom under a continuing cap should send a new `max_list_cost` instead. Deployments, which copy a budget onto each session they start, follow a different rule. A deployment's budget can be cleared with the same null syntax and set again later.